**Where to keep Claude Agent SDK sessions as a deployment grows**

The number of hosts decides how a deployed Claude Agent SDK agent should persist its sessions, the saved conversations that it resumes later. On one machine, or on Modal, mounting a volume at `/data` does the job, and the Claude Cookbook's Python research agent is set up that way. Production spread over several hosts calls for transcripts copied to storage that the hosts share, for example Redis, Postgres or S3. The SDK component that makes those copies is a `SessionStore` adapter.